"Mark as unread" was an action available for chats in Claude Desktop. Version v1.46388.1, released 2026-09-04, removed it. The removal appeared among that release's General changes, not among the ones specific to Code, Cowork, or third-party deployments. Instructions that tell a user to choose "Mark as unread" on a chat describe the app before that version.